The backend of a genealogy app consists of short-lived functions that cannot hold a connection open. Users still tap Refresh to see whether an agent's family-history booklet has passed its quality check.

Claude Managed Agents (beta, header `managed-agents-2026-04-01`) offers two ways to follow an outcome, the rubric-graded target that the agent works toward. A long-running client can listen on the event stream for `span.outcome_evaluation_end`. This backend fits the other way: poll `GET /v1/sessions/{session_id}` and read `outcome_evaluations[].result`. With the Python SDK:

```python
session = client.beta.sessions.retrieve(session.id)

for outcome in session.outcome_evaluations:
    print(f"{outcome.outcome_id}: {outcome.result}")
```

Until an evaluation completes, `result` is `pending`, `running` or `evaluating`, and the app should show the booklet as in progress. A completed evaluation reports a value such as `satisfied`.